**Will one Messages API call finish a whole desktop task?**

*First project with Claude computer use. I sent a prompt, got back `stop_reason: "tool_use"`, and nothing happened on my screen.*

One call covers only the first turn. That response is Claude asking for actions, and something on your side has to carry them out and report back. The program that does this is the agent loop, the core of any computer use integration. It handles all communication between Claude and the environment by repeating a cycle: Claude requests actions, your application runs them on the desktop it controls, and the results, such as screenshots and command outputs, go back to Claude in a new request. Claude reads those results and either asks for further actions or answers in plain text. The cycle repeats without input from the user.